On a single Monday, a developer at a small agency faces four tickets: lay out the skeleton of a new block plugin, adjust an existing theme, add a shop to a client's site, and begin a fresh project for a new customer. He wonders whether Claude can help with all four or only with work that starts from nothing.

The Build with WordPress plugin for Claude covers each case. It lets users build WordPress themes, plugins, custom blocks and online stores with Claude. According to its marketplace listing, Claude writes "clean, well-structured code" whether the user is scaffolding a block plugin, making changes to a theme, adding commerce to a site or starting a brand new project.

He handles each ticket the same way: he asks Claude for the WordPress work, and the plugin's right skills activate automatically.